Looking through a rep's recent actions, outbound manager Bea finds a list of contacts that were researched but never sent anywhere, and she wants to keep it for follow-up. When a drill-down gives a manager a list worth acting on, the Common Room plugin's manager-report skill offers to save it as a segment.

Claude collects the `recordId`s from the drill-down rows, paging with the cursor until the list is complete. Contacts and organizations stay separate, because one segment holds one record type. After asking Bea, Claude creates the segment with `commonroom_create_segment`, using no filter, setting `entityType` to `contact` or `organization` to match the records, and naming it after the report and window. It then adds the records with `commonroom_update_object`, up to 100 per call, so a list of 250 contacts would take at least three calls.